**Claude for Manufacturing: what the plugin contains**

Claude for Manufacturing is a plugin for Claude, aimed at the written work of a manufacturing business. Anthropic announced in the Claude changelog that it had become available to install on two plans, Team and Enterprise. The changelog entry files it under the Plugins feature and the Operations department.

Anthropic describes the plugin by its two kinds of parts: 17 skills and four connectors. The skills carry out the plugin's tasks, and the connectors link Claude to outside business systems. Together they draft three kinds of document, namely quotes, quality reports, and supplier requests, and they draw the material from the systems a company already runs.

The four connectors reach these products:

- Autodesk Fusion
- Infor
- Microsoft 365
- Oracle NetSuite

The word "drafts" in Anthropic's description matches the way the skills are designed. According to Anthropic, the skills in Claude for Manufacturing are built to end with a person's review before work reaches a customer or supplier. A quote meant for a customer, or a request meant for a supplier, is therefore designed to pass in front of someone at the company before it goes out.